Seeing `slack_channel_enabled` during a Terraform removal means that Claude is still on in that Slack channel, so the Claude Tag API (beta, Claude Enterprise organizations only) declined to remove it. Apply `enabled = false` to the channel first, then remove it. To confirm the channel's state, read `settings.enabled` from the `anthropic_beta_claude_tag_slack_channel` data source with this argument, which returns the settings that apply after inheritance and not the stored ones:

```hcl
include_inherited = true
```